**Why starting Claude Code in an IDE terminal doesn't update the extension**

Starting Claude Code in a terminal inside an IDE stopped installing the IDE extension, and stopped updating it, as of the November 4, 2026 release, 2.1.318. Someone whose extension is missing or out of date on that version has two routes. They can open the extensions view of their editor and manage it there, or they can start Claude Code in an outside terminal and run the `/ide` command.